**Effort estimate: how much work each key event creates on Claude Platform**

Teams budgeting operations time for a customer-managed key (CMEK) can sort key events by what they demand. A CMEK lives in your AWS KMS, Google Cloud KMS or Azure Key Vault, and Anthropic encrypts your data with it. It's attached per workspace in the Claude Console, with access through Enterprise Frontier Safeguards (beta) or Enterprise Data Controls.

**Rotating key material: no Console work.** New material inside the same key is supported, and the Claude Console needs no edits. The workspace carries on with the key it already has.

**Adopting a different key: a migration.** Since an attached key stays attached for good, the existing workspace can't take another one. Plan for a new workspace created with the new key, plus the work of moving traffic over. Attach the key before the new workspace serves traffic, because it can take up to a day to take effect on a workspace that already does.

**Batches during a key service outage: no manual retries while the batch lasts.** If the key management service is unreachable, the Message Batches API keeps retrying requests by itself. It stops when the key becomes available or when the batch expires, so leave time to check for batches that expired first.

**Data after such an outage: expect a possible gap.** Data stored before the service became unreachable isn't altered. Records that Anthropic couldn't encrypt while the service was down aren't kept, so an estimate shouldn't assume that they appear later.